Owen, a network administrator, believes that his company's Claude apps gateway is reachable only from inside the network. After a firewall change, he wants a signal if that stops being true.

The gateway's `access.public_client` audit event provides one. Audit events are single-line JSON records that the gateway writes to stderr. This event carries the client IP of the first request per process to arrive from a public address while the allow list `access_control.allow_cidrs` is empty. It signals that the gateway may be reachable from the public internet.

Two limits shape how Owen reads it. The event blocks nothing, since the gateway serves the request as usual. It also covers only the first such request per process, so it isn't a count of public traffic. He can alert on the event name in his log aggregator and investigate the recorded address.